Marcus runs an MCP server for a recipe service. It turns away perfectly good calls: the request body says `Hello, 世界`, the header says `=?base64?SGVsbG8sIOS4lueVjA==?=`, and his check compares the two strings directly.

Under the Model Context Protocol (MCP) Streamable HTTP transport, version 2026-07-28, that header is a wrapped value. The prefix `=?base64?` and the suffix `?=` signal Base64-encoded content. Both markers are case-sensitive and MUST appear exactly in that lowercase form, so a client may not write `=?BASE64?`.

Servers and intermediaries that need to inspect such values MUST decode them. In particular, a server MUST decode an encoded `Mcp-Name` header (the tool name, prompt name or resource URI) or `Mcp-Param-{Name}` header (a mirrored tool parameter) before comparing it with the body during validation. Marcus fixes his check by removing the markers, decoding the Base64, and only then comparing.